**How to test an Agent Skill with skill-creator**

These steps use the skill-creator features that Anthropic released on March 3, 2026.

1. **Open the tool.** In Claude.ai or Cowork, ask Claude to use the skill-creator. In Claude Code, install the plugin or download it from Anthropic's repo.

2. **Write evals.** An eval is a test that checks Claude does what you expect for a given prompt. Define some test prompts, add files if the prompts need them, and describe what good looks like. Skill-creator then tells you whether the skill holds up. Anyone who has written software tests will find the pattern familiar.

3. **Run the evals in parallel.** Running evals one after another can be slow, and context that accumulates can bleed between test runs. Skill-creator's multi-agent support avoids this by spinning up independent agents that run the evals in parallel. Each agent starts in a clean context and has its own token and timing metrics.

4. **Benchmark the skill.** Benchmark mode runs a standardized assessment built on your evals. It tracks three measures: eval pass rate, elapsed time and token usage. Run it after a model update, or as you iterate on the skill itself.

5. **Decide where results go.** The evals and their results stay with you. You can store them locally, integrate them with a dashboard, or plug them into a CI system.